# Decision guide: remote or local Microsoft 365 connector for Claude Desktop

When Claude Desktop runs on third-party inference, a connector registered in your own Microsoft Entra tenant lets Claude read Outlook mail and calendar, OneDrive, SharePoint, and Teams. You choose between a remote connector that Anthropic hosts and a local connector built into the desktop app. Four questions help settle the choice.

**Will users need SharePoint lists, sharing links, HTML pages on SharePoint sites, or OneNote?** Choose the local connector. It is the only one that works with these four kinds of content.

**Do you use device-based Conditional Access?** Choose the local connector, which supports it on managed Windows and Mac devices through brokered sign-in. The remote connector doesn't support it, because its server-side token exchange has no device identity.

**Is your tenant in a US Government cloud?** Support is built into the local connector; set `azureCloud` for GCC High and DoD. The remote connector requires a separate connector deployment, which you arrange by contacting your Anthropic representative.

**Does your organization follow HIPAA compliance?** Use the local connector, because the hosted Microsoft 365 server has not been evaluated for HIPAA compliance. Check your inference provider too. Anthropic's BAA (business associate agreement) doesn't cover Claude Desktop on Claude Platform on AWS or on Claude Models on Google Cloud (Anthropic managed), even with HIPAA readiness enabled. Keep PHI (protected health information) out of sessions that use either of those providers.